**Steps to upgrade `axt-verify` for a new leaf version? Do I need a fresh state file?**

Keep the state file you have. `axt-verify` is Anthropic's Go verifier for the Access Transparency transparency log (beta), and a leaf version is the set of event fields in a log entry. Print your current release, then install the newest one as you did originally (Go 1.27 or newer):

```bash
axt-verify version
go install github.com/anthropics/axt-verify/cmd/axt-verify@latest
```

Continue with the same `--org`, the same `--state` file and the same schedule. Upgrading early is fine: the newer release rebuilds earlier leaf versions too, so before your log starts writing the new version it verifies everything as before. If you might roll back, copy the state file before the new release first runs.